Two requests that both say nothing about dynamic workflows (an agent's ability to start workflow runs) can leave a Claude Managed Agents (beta) agent in opposite states. In the first, a new `multiagent_20261001` agent is created, or an existing agent is moved to that type, and it comes out with workflows enabled. In the second, an agent of that type whose workflows were already disabled is updated, for instance to revise its `system` prompt, and workflows stay off. Both requests simply left out the `workflows` field.